While building a helpdesk bot for Zoom chat, Tomás opens his app's **Scopes** page and finds three permissions listed that he never typed in. He wonders whether a colleague changed the app.

Probably nobody did. According to the team-chat environment setup guide in the Zoom plugin (anthropics/knowledge-work-plugins), turning on Team Chat Subscription, the setting that holds a bot's slash command and webhook endpoint, adds the Chatbot API scopes automatically. A scope is a permission the app holds. The three are:

- `imchat:bot`, for basic chatbot functionality
- `team_chat:read:list_user_channels:admin`, for listing channels
- `team_chat:read:list_members:admin`, for listing members

So Tomás does not add these by hand. An app that uses the user-level Team Chat API works differently: its scopes, such as `chat_message:write`, are added manually.